**Q: When Claude for Manufacturing looks for past jobs to check a quote against, I'm guessing it tries the exact part number before anything that's merely similar. Right?**

Right. The quote-build skill searches for comparables in a fixed order: the same part number first, then similar parts by material, process and size. A comparable is a similar job made earlier at a known price. The skill's cost-buildup reference calls it the fastest sanity check an estimator has, and sums the idea up as "we made something like this last year for $X." Each comparable found is presented with what made it comparable and how the new job differs.